Dmitri, a librarian assembling a guide to local history websites, wants an assistant to work through whole sites. He asks what controls he would have over such a job: a way to begin it, check on it, see his jobs and end one. Working through a site like this is called crawling, one of the capabilities that Nimble's Claude marketplace listing names along with search, extraction and mapping. The Nimble connector for Claude has four crawl tools:

```
nimble_crawl_run
nimble_crawl_status
nimble_crawl_list
nimble_crawl_terminate
```

Their endings (run, status, list and terminate) line up by name with the four things Dmitri asked about. All four share the prefix `nimble_crawl_`, which sets them apart among the connector's 18 tools.